**Sandbox restrictions that silently did nothing**

Helen administers Claude Code for an engineering department and delivers managed settings, the configuration controlled by administrators, from more than one source. One source locked down sandbox domains and read paths. A second, higher-priority source covered unrelated settings and said nothing about the sandbox. In testing, the lockdown had no effect.

She had hit a security bug that Claude Code 2.1.126 (May 1, 2026) fixed. Before the fix, `allowManagedDomainsOnly` and `allowManagedReadPathsOnly` were ignored when a higher-priority managed-settings source lacked a `sandbox` block.

The remedy is to move every machine to 2.1.126 or later. Helen asks each developer to run `claude --version`, and she treats older installations with layered managed settings as ones where those two restrictions may have been ignored.